Late in the afternoon, an in-house lawyer at a logistics company sees that a search of her legal database came back nearly empty on one jurisdiction's rules. She wants to know whether the draft will quietly be padded with material from elsewhere.

The "No silent supplement" rule in the pia-generation skill, part of Anthropic's claude-for-legal privacy-legal plugin, forbids that. It applies when a query to the configured legal research tool returns few or no results for a regime's DPIA or risk-assessment triggers, or for its lawful-basis rules. In that case Claude is told to report what was found and stop. It must not fill the gap from web search or model knowledge without asking.

The skill's reason is stated in one line: "A lawyer decides whether to accept lower-confidence sources." The choice of how to continue the Privacy Impact Assessment (PIA) stays with her.